**Q: What's the "END OF ANSWER" line in siege answer files?**

A: It is bookkeeping. In the `/math-proof:siege` skill of the math-proof plugin for Claude Code, every finished result file written by a worker ends with a line of this form:

```
=== END OF ANSWER … ===
```

The plan brief, which is the set of instructions given to the judge sub-agent that reads these files and plans the next round, states that the line is not part of the mathematics. The judge must leave it out of anything it splices or quotes from a result file, so a passage copied from the end of an answer stops before that marker.